`--http-record` is the test flag that refreshes HTTP snapshots in anthropic-sdk-python, the repository of the Anthropic SDK for Python. These snapshots capture the HTTP requests that some tests make.

```bash
./scripts/test --inline-snapshot=fix --http-record -n0
```

The flag is not always wanted. Using `--inline-snapshot=fix` without `--http-record` updates only the inline snapshots, which is useful when the endpoint hasn't changed but the code handles the response differently and the assertions need updating.